Fatima is writing the technical plan for a smart TV app that connects to Zoom. Her manager wants two answers: which secrets the app needs, and how long a sign-in lasts. The Zoom plugin's OAuth guide gives both for Zoom's Device Authorization Flow, the flow for devices without a browser.

The required credentials are a Client ID and a Client Secret. On lifetimes, the access token lasts 1 hour. The refresh token has no single fixed lifetime in the guide: it varies, and about 90 days is common for some user-based flows. The guide adds that this should be treated as changeable behavior. Fatima can therefore write the 1-hour access token into her plan as stated, while listing the roughly 90 days as a common figure that may change and that the app should not depend on.